Kuliko AI's listing in the Claude marketplace says the product adapts to the user's learning, tracks progress and helps the user focus on what to practice next. Kuliko also states that subjects, study materials and progress stay connected to the user's Kuliko account, so they are available wherever the user learns. Every subject is organized in one study library.